**Is there any way to pay less for extra Claude usage if I know I'll need it?**

*I go past my plan's included limits most months and end up paying for usage credits. Can I pay ahead and get a better rate?*

Yes. Claude usage bundles are prepaid packs of usage credits, the credits you spend once you exceed your plan's included limits. Buying a bundle saves up to 30% compared to standard usage credit rates. The discount grows with the size of the bundle, so the largest one gives the full 30% and the smaller ones give less. Bundles are sold on Pro, Max, Ultra, and Team plans. Keep in mind that a bundle purchase is non-refundable, so pick a size that matches what you expect to use.